**Where MCP server authentication goes in Claude Managed Agents**

An MCP server declaration on a Claude Managed Agents agent carries no authentication. In the Anthropic Java SDK (beta), it holds just a name and a URL:

```java
BetaManagedAgentsUrlMcpServerParams.builder()
    .name("github")
    .url("https://api.githubcopilot.com/mcp/")
    .build()
```

That object is passed to `.addMcpServer(...)` when the agent is created. The credential for the URL lives in a separate object called a vault, and the link is made per session. When building `SessionCreateParams`, add this call so that the session has credentials for the agent's MCP server URLs:

```java
.addVaultId(vault.id())
```